**Seeing `worktree removal failed, kept: <path>` in my remote-control terminal. Meaning?**

`claude remote-control` tried to clean up a session's worktree that your Claude Code `WorktreeCreate` hook made, and the directory was left on disk. The message appears in the terminal where `claude remote-control` is running, and there are two causes:

* No `WorktreeRemove` hook is configured. On this route Claude Code keeps the worktree and doesn't fall back to git.
* Your `WorktreeRemove` hook exited non-zero, and the directory at `worktree_path` still existed afterward.

For the first cause, pair your `WorktreeCreate` hook with a `WorktreeRemove` hook. For the second, find out why the hook failed.